**Q: Our gateway doesn't send keep-alive pings, and Claude Desktop gives up too soon. Can we make it wait longer, say half an hour?**

You can lengthen the wait, but not to half an hour on the Code tab. In Claude Desktop v6.28899.2 (2026-11-19), the managed key `inferenceStreamIdleTimeoutSec`, the stream idle timeout, began also lengthening the wait for a gateway that sends no keep-alive pings. Raising the value is therefore the way to address your case on that version.

On the Code tab, values above 900 add nothing. A value of 1800 gives Code sessions no more time than 900 does.